# Exercises: Reading Skill References in TypeScript

These exercises use an agent definition for Claude Managed Agents (beta `managed-agents-2026-04-01`), written with the TypeScript SDK. Skills are reusable resources that the agent uses when they are relevant to its task.

```ts
const agent = await client.beta.agents.create(
  {
    name: "Financial Agent",
    model: "claude-opus-5-6",
    system: "You are a financial analysis agent.",
    skills: [
      { type: "anthropic", skill_id: "xlsx" },
      { type: "custom", skill_id: "skill_abc123", version: "latest" },
    ],
  }
);
```

**Exercise 1.** The agent must also produce slide decks and PDFs. What do you add?

*Answer:* Two entries, `{ type: "anthropic", skill_id: "pptx" }` and `{ type: "anthropic", skill_id: "pdf" }`. Pre-built Anthropic skills are identified by name, and `"docx"` would add Word documents in the same way.

**Exercise 2.** Where does `"skill_abc123"` come from?

*Answer:* It is an ID from the Skills API, the API for managing an organization's own skill definitions. An entry with `type: "custom"` puts that ID in `skill_id`.

**Exercise 3.** A session in a cloud sandbox mounts a repository through the `github_repository` resource. Its root `.claude/skills` directory contains a skill named the same as one attached above. Which one does the agent get?

*Answer:* Both. Repository skills coexist with attached skills, and each of the two is announced with its own path.

**Exercise 4.** Two mounted repositories each contain a skill called `reconcile`. Does one displace the other?

*Answer:* No. The same rule covers name clashes between repositories, so both stay available and their paths distinguish them.